Starting the assistant's reply for it, by placing a partial assistant turn last in the conversation, can earn a 400 error from Claude Sonnet 5.6. This technique is called prefill, and Messages API requests to the model can't end `messages` (or `Messages`, in C# and Go) that way. Adjusting how the model samples its output carries the same risk: requests to Claude Sonnet 5.6 have to omit all three sampling parameters, namely `temperature`, `top_p` and `top_k`.